**Q: New to Zoom app publishing here. Do I have to explain the permissions my app asks for, and what should that text look like?**

You should. According to the Marketplace Publishing & ISV Guide in the Zoom plugin (partner-built, in Anthropic's knowledge-work-plugins repository on GitHub), each OAuth scope, meaning each permission the app requests, needs a clear user-facing description in the Zoom Marketplace. The guide offers three examples:

| Scope | User-facing description |
|---|---|
| `meeting:read` | View your meetings |
| `meeting:write` | Create and update meetings on your behalf |
| `recording:read` | Access your meeting recordings |

All three are short and address the user directly. The guide's pre-submission checklist begins with the same point: all required scopes have descriptions.